Hundreds of hobbyists contribute to a game's modding repository, and its `AGENTS.md` accepts edits from any of them. A mod-building assistant on the Claude API copies that file into its system prompt so Claude knows the project's conventions.

That exposes the assistant to indirect prompt injection: instructions planted by a stranger could arrive in a position that speaks for the operator or the user. The test is whether the user would expect Claude to trust the text. A shared `AGENTS.md` or `CLAUDE.md`, or stored memory, that fails this test stays out of system messages and out of user message text. In new conversations it stays out of `system` as well. Its only channel is a `tool_result` block.

On models with preserved thinking, changing `system` in a conversation already running can invalidate its thinking, so the assistant builds the cleaned-up prompt for new conversations.